The Ship Your First Managed Agent workshop from Anthropic demonstrates what happens without memory at the end of Part 2. The participant starts one more session and gives it the same three on-call pages that an earlier session already investigated. The new session starts from zero and does all the work again, since sessions share nothing with each other at this stage. Part 3, which adds memory stores, fixes that.